**May I tidy up the assistant message before returning tool results?**

*Our storage layer normalizes every turn: it sorts blocks by type and throws away ones with no content. Will that matter once we're on Claude Opus 5.6?*

Yes, both steps can make requests fail. When you return tool results to Claude Opus 5.6 through the Messages API, thinking blocks that were edited, reordered or partly dropped produce a 400 error. Sorting can change their order, and discarding blank blocks removes them.

Blank blocks will be common, because Claude Opus 5.6 thinks on every request and returns `thinking` blocks empty by default. Those empty blocks still have to go back. Store the assistant message exactly as you received it, and echo that copy in the request that carries the tool results.